Priya maintains an internal tools repository, and a teammate who has since changed teams published a skill through the Claude API months ago. Nobody kept a local copy of the files. Priya wants to read exactly what one particular version of that skill contains before she changes anything.

The Claude API has an endpoint for this, Download Skill Version Content, which is documented in the beta part of the API reference. It returns the content of one skill version packaged as a zip archive:

```
GET /v1/skills/{skill_id}/versions/{version}/content
```

Priya fills in the skill's identifier and the version she cares about, sends the GET request, saves the response as a zip file and unpacks it. Since the endpoint sits among the beta endpoints, she notes that status in her script's comments.